Among the things that the FHIR Developer agent skill provides to Claude Code are two kinds of patterns for HL7 FHIR R4: RESTful API patterns and validation implementation patterns. HL7 FHIR R4 is a standard for healthcare data exchange. The two sets of patterns match two jobs the skill is designed for, namely building FHIR-compliant REST APIs and implementing clinical data validation.